An activity created on October 1 that first becomes queryable on October 10 is far outside a 4-hour look-back window. SIEM (security information and event management) integrations that copy Security posture activities from the Compliance API Activity Feed catch delays of up to 14 days by running their usual read loop once a day over the last 15 days. This pass is the daily re-read, and the integration records the start time of every one that completes.